ACE, Caylent's Anthropic Consulting and Engineering practice, was seeing demand concentrate among software-intensive enterprises, according to Anthropic's Caylent case study. Caylent's team saw the question from those companies changing and put it this way: "They have stopped asking whether AI belongs in the software development lifecycle and started asking how to operationalize it."